The renewal-watcher agent is a scheduled agent in the Commercial Legal plugin for Claude, and it runs weekly by default. On each run it checks the renewal register and posts what is coming up. The posts go to the channel named in this file:

`~/.claude/plugins/config/claude-for-legal/commercial-legal/CLAUDE.md`